**Identity token sources and the single-use rule**

Every exchange in Workload Identity Federation begins with a JWT signed by an OpenID Connect identity provider, which Anthropic verifies before returning a short-lived Claude API access token. The origin of that JWT depends on where the workload runs.

Cloud platforms supply their own. AWS offers STS web identity tokens, Google Cloud's metadata server issues Google-signed identity tokens, and Microsoft Entra ID provides Managed Identity through IMDS. Kubernetes workloads have three routes: projected service-account tokens on EKS, Entra Workload ID on AKS, and projected service-account tokens on self-managed or on-premise clusters. CI workflows on GitHub Actions use the Actions OIDC token. Okta service applications obtain theirs through the client-credentials flow. Workloads identified by SPIFFE present JWT-SVIDs issued by SPIRE, Idira Secure Workload Access or another conformant issuer.

One rule applies regardless of origin. If the JWT contains a `jti` claim, it can by default be exchanged once. A workload that fetches its own tokens from the provider therefore needs a newly minted JWT for each exchange. The typical mistake is placing the fetch outside a retry loop, so that the second attempt resubmits the JWT that the first attempt already exchanged. Moving the fetch inside the loop gives every attempt an unused token.

Replays are visible in the Claude Console. The authentication history page, at `platform.claude.com/keys/workload-identity?tab=history`, shows a rejected repeat with the reason `jti_reused`, which identifies reuse of the JWT as the cause of the failure.